**Four calls attempted, two returned, none to execute**

Suppose the third of four tool calls uses a tool with `strict: true` and its input doesn't match the tool's schema. The Claude API leaves out calls three and four, and calls one and two can still appear. Those survivors must not be executed, and apart from some exceptions the Python and TypeScript SDK tool runner skips them. On models later than Claude 5.5, such a response can stop with `schema_enforcement_failed`.